**Raising the Claude Code version pin**

The version pin, set with `requiredMaximumVersion` or with `DISABLE_UPDATES` where the organization distributes Claude Code through its own channel, keeps developers on a tested release. Before an administrator raises it in an LLM gateway deployment, two steps come first: reading the changelog entry for the new Claude Code release, and testing that release against the gateway. The gateway is the organization's service that forwards Claude Code requests to its model provider, and a new version can behave differently even with the gateway configuration unchanged.